A fantasy-football advisor stays in one chat with each user through a whole draft night. Its developer wants two things: to upload only the newest messages each turn, and to have the API condense old turns when asked. On the Claude Messages API, these cannot share a request. The first is a message thread, a beta feature that uses the `thread` field on `POST /v1/messages` and needs the `message-threads-2026-08-12` header on every request. The second is compaction on demand. Threads don't support compaction in any form, and a request that has `thread` and also sets the `compaction` parameter returns a 400. The developer keeps `thread` and leaves `compaction` out. When the draft chat needs shrinking, the app writes a summary in its own code and opens a new thread from it.